Picking between Bedrock's two `bedrock-runtime` APIs can decide which Claude betas an application is able to use. A team that writes its Amazon Bedrock integration against InvokeModel is on the API through which one such beta, Resumable Messages, is offered. Two conditions describe its status on this endpoint: the feature is still in beta, and InvokeModel is the API it works through.